**There's a read-only credential in our Claude Tag Bundle. Can my automation edit it, remove it, or add another credential for the same host?**

None of those works through the Claude Tag API (beta, Claude Enterprise organizations only). A read-only credential is changed in claude.ai. Trying to update or delete it by API returns `credential_read_only` with status `400`.

Overlapping it is refused too. If the `allowed_hosts` in your request covers a host that the read-only credential also covers, the response is `credential_host_in_use` with status `409`, and `error.details.credential_id` identifies the read-only credential. You can clear that conflict in either of two ways: leave the host out of your request, or open claude.ai and remove the host from the read-only credential.